**Worked example: drafting email replies with Claude in Chrome**

This walk-through follows an email scenario that Anthropic used in August 2026 to explain prompt injection.

1. **Setup.** A user installs Claude in Chrome from the Chrome Web Store. On an Enterprise plan, an admin can manage it in Organization Settings and may have limited it to approved domains.

2. **The task.** In the browser, the user asks Claude to draft replies to their emails. Claude in Chrome can work across tabs.

3. **The attack.** One message contains a hidden instruction telling Claude to forward the user's other emails to the attacker. This is prompt injection: instructions concealed in a web page, email, document or form field, possibly never seen by the user, that try to make an agent act against the user's wishes.

4. **How the text arrives.** To open the email, the model makes a tool call. The message's content comes back as a tool result, and that result is what the model reads.

5. **The screening.** Anthropic trains probes to scan tool results for potential injections. If a probe flags this message as a likely attack, Claude receives a warning to regard the content with suspicion and, where needed, to check with the user before taking an action. Anthropic introduced these probes with Claude Opus 4.5 and later widened the range of attacks they cover.

6. **Afterward.** The user can continue the conversation in the Claude desktop, mobile or web app.

Two limits applied as of general availability on August 26, 2026. If the replies depended on a file stored on the computer or on another application, the Claude desktop app was still needed. Claude in Chrome itself did not yet run on mobile or on other Chromium browsers.